**OK, so the user has authorized my Zoom App and I have the tokens. How do I actually get the app to open in the Zoom client from there?**

The Hello World Zoom App in the partner-built Zoom plugin for Claude (anthropics/knowledge-work-plugins) uses a deeplink, a link that opens the app in the Zoom client. After its `/auth` callback exchanges the OAuth code for tokens, it POSTs `{ action: '' }` to `https://api.zoom.us/v2/zoomapp/deeplink`, sending the access token as a Bearer header. It then redirects the user to the `deeplink` value in the response.

```javascript
const deeplink = await axios.post('https://api.zoom.us/v2/zoomapp/deeplink',
  { action: '' },
  { headers: { 'Authorization': `Bearer ${tokenResponse.data.access_token}` } }
);

res.redirect(deeplink.data.deeplink);
```

Here `tokenResponse` is the axios response from the token exchange. If either request fails, the route answers with status 500 and "Authorization failed".